**Answering mocked tools without a model call**

In a Claude Code plugin eval, a mocked MCP tool that an agent answers can be served from a recording, with no model call. The recordings originate in clean runs: `claude plugin eval` (v2.1.269 and later) saves those agent-mock answers under `evals/results/<timestamp>/mock-recordings/`, next to a file called `ADOPT.txt`. Once adopted, they are stored per server in `evals/mocks/.replay/<server>/`.